Three steps take a .NET project from nothing to a client for the Claude API that Anthropic runs behind a Google Cloud project. First, add the dependency with `dotnet add package Anthropic.GoogleCloud`. Second, put `using Anthropic.GoogleCloud;` at the top of the C# file. Third, create the object:

```csharp
var claude = new AnthropicGoogleCloudClient();
```

That class, `AnthropicGoogleCloudClient`, is the beta C# client for Claude Models on Google Cloud (Anthropic managed).